The server certificate's expiry date shows whether daily renewal is healthy on a Claude Enterprise MCP tunnel install that uses a setup token or your own CA. Working renewal keeps the date about 30 days away or more, so a closer or past date points to a failure. A distant date is not proof of success, though. Look again once that date is under 30 days away.